**`@claude approvals rerun` with a full SHA**

On a fork's pull request, `@claude approvals rerun` followed by the latest commit's full SHA vouches for that commit in Claude Approvals, the GitHub check that tracks required approvals. It applies outside observe mode, where the check ends neutral, and it needs write access. Read the change first, then post a new comment that contains nothing but the command:

```
@claude approvals rerun <full SHA of the latest commit>
```

Classifiers, such as Code Review, can then run for that commit, and their runs are billed.